**The `allow_remote_sessions` policy and `/web-setup`**

`allow_remote_sessions` is an organization policy that, when off, hides Claude Code's `/web-setup` command, which connects GitHub for cloud sessions. Submitting the command in that state returns:

```text
Cloud sessions are disabled by your organization's policy
```

Before Claude Code v2.1.268, the same case returned `Unknown command: /web-setup`. The command is also hidden when an Enterprise organization has Zero Data Retention enabled or has the HIPAA configuration applied.